# How to try your first Claude Code plugin

A plugin is a bundle of components, such as skills, agents, hooks, and MCP servers, that Claude Code installs together. These steps use a marketplace, which is where most plugins come from. A marketplace is a catalog: it lists plugins along with the place to fetch each one. Loading a plugin from a folder someone gave you and building your own are the alternatives.

1. **Open the plugin interface.** Start a Claude Code terminal session and run:

   ```
   /plugin
   ```

2. **Browse.** The **Discover** tab shows the plugins from your marketplaces. Find one that matches the work you do.

3. **Look at the footprint first.** Open the plugin from the **Marketplaces** tab in `/plugin`. If it belongs to Anthropic's official marketplace, a **Context cost** estimate appears there.

4. **Decide whether you trust it.** Whatever a plugin runs, it runs as you, with your permissions. Any MCP servers it defines (tool servers that Claude Code connects to) run alongside each session where the plugin is enabled. Its hooks, which are commands tied to points in the Claude Code lifecycle, fire when their events occur. Review the plugin's security and trust before you go on.

5. **Install.** Return to the **Discover** tab and install the plugin.

6. **Check back later.** The **Installed** tab has a group named **Not used recently**, which lists plugins you could turn off.